**`https://zoom.us/oauth/authorize` in the Zoom plugin's state + PKCE example**

`https://zoom.us/oauth/authorize` is the URL to which the app redirects the user in the state + PKCE example of the partner-built Zoom plugin (Anthropic's knowledge-work-plugins repository). The app sets six query parameters on it. `state` supplies CSRF (Cross-Site Request Forgery) protection, while `code_challenge` and `code_challenge_method` belong to PKCE, the protection against authorization code interception.

```javascript
const authURL = new URL('https://zoom.us/oauth/authorize');
authURL.searchParams.set('response_type', 'code');
authURL.searchParams.set('client_id', CLIENT_ID);
authURL.searchParams.set('redirect_uri', REDIRECT_URI);
authURL.searchParams.set('state', state); // CSRF protection
authURL.searchParams.set('code_challenge', code_challenge); // PKCE
authURL.searchParams.set('code_challenge_method', 'S256');

res.redirect(authURL.toString());
```